# Design note: identifying actors in a spend dashboard

Our dashboard reads the Claude API endpoint `GET /v1/organizations/spend_limits/effective` (List Effective Spend Limits), which serves Claude Enterprise organizations and does not support Claude Console organizations.

## Stored shape

Responses contain `data`, an array of SpendSummary objects, plus `next_page`. We store every SpendSummary field as received: `actor`, `scope`, `source`, `spend_limit_id`, `period`, `currency`, `amount`, `period_to_date_spend` and `auto_raise`.

## Two kinds of actor

`actor` has two variants, so the display code branches on `type` first.

- `user_actor` is a user within the organization. It carries `user_id`, `name`, `email_address` and `deleted`.
- `scoped_api_key_actor` is a scoped Admin API key that acts on the organization's behalf. It carries `scoped_api_key_id` and has none of the user fields.

## Keys and labels

Users are keyed on `user_id`, because the human-readable fields are nullable. `email_address` and `name` both become null if the account has been deleted or is unavailable, and `name` is null as well for someone who never set one. The "Deleted" badge depends solely on `deleted`, which is true only for deleted accounts. A null email is not enough evidence.

```python
def label(actor):
    if actor["type"] == "scoped_api_key_actor":
        return "Admin API key " + actor["scoped_api_key_id"]
    if actor["deleted"]:
        return "Deleted: " + actor["user_id"]
    return actor["name"] or actor["email_address"] or actor["user_id"]
```

The Python function above falls back to the ID when an unavailable account offers neither name nor email.

## Team views

A team page refreshes only its own members by sending their tagged IDs (`user_...`) in the `user_ids[]` query parameter. That parameter takes no more than 100 entries, so a team of 250 is split across three requests.